**Q: I log `usage.input_tokens` and assumed it totals both attempts when a Claude request falls back. Does it?**

Not in Anthropic's documented example for server-side fallback (Messages API beta, `server-side-fallback-2026-07-01`), where the top-level counts equal those of the fallback attempt that answered:

```json
"usage": {
  "input_tokens": 412,
  "output_tokens": 264,
  "iterations": [
    {
      "type": "message",
      "model": "claude-opus-5-5",
      "input_tokens": 535,
      "output_tokens": 0,
      "cache_read_input_tokens": 0,
      "cache_creation_input_tokens": 0
    },
    {
      "type": "fallback_message",
      "model": "FALLBACK_MODEL_ID",
      "input_tokens": 412,
      "output_tokens": 264,
      "cache_read_input_tokens": 0,
      "cache_creation_input_tokens": 0
    }
  ]
}
```

The declined attempt's 535 input tokens show up only in `usage.iterations`. That array lists each attempt with its model and four token counts, using type `message` for the requested model and `fallback_message` for a fallback model. `FALLBACK_MODEL_ID` is a placeholder for the answering model's ID.